A session in Claude Managed Agents (beta) is created for a particular agent, so the agent's ID has to exist first. That ID starts with `agent_` and is found in the `id` attribute of the object returned at agent creation. With the Anthropic Python SDK, a label, a model and a list of tool definitions are passed in:

```python
# tools is a list of tool definitions
agent = client.beta.agents.create(
    name="Release Agent",
    model="claude-opus-5-6",
    tools=tools,
)
agent_id = agent.id  # Keep this for the session
```

The method doing the work is `client.beta.agents.create`.